After regenerating her travel app's destination index three times from an identical Claude prompt, a developer finds that the scores differ by more than any single prompt edit could plausibly gain. Her first instinct is to score each index many more times.

That would not help. Reps, the repeated eval runs, added over a single build cannot see build variance, which is the run-to-run difference between regenerated artifacts. When hill-climbing a Claude-powered app against a fixed eval and the build spread exceeds a plausible one-edit effect, she has two remedies:

- Build K times per variant, meaning several indexes for each prompt version, and compare means pooled across the builds.
- Move the lever closer to the score, so that the thing she edits is less separated from the result by the stochastic generation step.